The `configs` entry of the agent toolset is where Claude Managed Agents (beta) holds the settings for its `web_search` and `web_fetch` tools. Five fields are involved:

| Field | Effect |
|---|---|
| `enabled` | Turns the tool on or off |
| `allowed_domains` | Limits reachable sites to those listed |
| `blocked_domains` | Restricts reachable sites by excluding those listed |
| `user_location` | Localizes search |
| `max_content_tokens` | Caps the fetched content |

All five sit on the toolset's `configs` entry.